**`"oversized_image": "error"` against pipeline drift**

`"oversized_image": "error"`, set under `transformations` on an image block, exposes drift in a pipeline that pre-resizes images for Claude. Drift here means that server-side resizing comes back without anyone noticing. Two changes can cause it: adding a new image source, and moving to a model on a different resolution tier. With the setting in place, the Messages API answers an image that would be resized with a 400 `invalid_request_error`.

```json
{
  "type": "image",
  "source": { "type": "base64", "media_type": "image/png", "data": "..." },
  "transformations": { "oversized_image": "error" }
}
```